When a booking agent built on Claude crashes because a tool received malformed arguments, adding a response schema through `output_config.format` will not fix it. That field belongs to JSON outputs, which shape only Claude's own response. The agent needs guaranteed schema validation on the names of tools and on their inputs. Claude Platform provides that guarantee through strict tool use, which is turned on with `strict: true` on the tool.